One invoice batch out of twelve came back untouched in a bookkeeping app's month-end job. The developer wonders what the responsible helper was actually asked to do, and finds no workflow text on the stream she has been watching.

In Claude Managed Agents (beta), a dynamic workflow is a plan that the agent writes and that hands work to threads, each a separate event stream with its own conversation history. The first input that the workflow gave a thread appears as an `agent.thread_message_received` event on that thread's own stream.

She should therefore open the stream of the thread that handled the untouched batch and read that event. It shows what the thread was first told, for instance whether the batch was mentioned at all. Reading it takes no paid turn in the session.